# Design note: application control rules for Claude Desktop SSH sessions

An application control policy decides which programs may run on a device. Claude Desktop's SSH remote sessions depend on three permissions, and each missing one has its own error card.

**The app starts the sign-in helper.** This helper displays the OpenSSH client's prompts. If the operating system blocks it, the card is "This computer won't start Claude's SSH sign-in helper"; if it is absent or broken, the card is "Claude's SSH sign-in helper isn't working on this computer". Both situations break password, one-time code and key passphrase sign-ins, and stop automatic reconnection with a saved password. For the blocked case, allow the helper programs on Windows. On macOS and Linux, allow `claude-ssh-askpass` in the folder shown under **View details**, and for `spawn EACCES` on Linux make sure that folder isn't mounted `noexec`. The user then tries again. Windows has a fallback: from Claude Desktop 4.16336.0, with `sshTransport` unset or `auto`, the built-in client connects when the app itself can't start the helper.

**`ssh` starts the helper too.** When the `What failed:` line reads `ssh seems unable to start it, though Claude can`, the policy must let `ssh` launch `claude-ssh-askpass` (macOS and Linux) or the program on the `Not working:` line (Windows). Until it does, users should not retry, since every attempt can send the host empty passwords that can count toward an account lockout.

**`ssh-keygen` runs.** On Windows or Linux with the built-in client, blocking the `ssh-keygen` beside the program named by `sshClientPath` leads to "Ask your IT team to fix the configured SSH program", or "The SSH program your organization configured can't be used" in the connection test. Allow the program on the `ssh-keygen:` line of the details.